Each morning a bakery wholesaler's app must turn overnight orders into a production plan. The developer is naming database tables and needs one word for "today's run of the assistant" and another for the messages passing back and forth during it.

Claude Managed Agents (beta) has terms for both. Today's run is a **session**: one running instance of an agent, inside an environment, performing a specific task and generating outputs. The agent holds the model, system prompt, tools, MCP servers and skills, and the environment sets where the session runs.

The messages are **events**, exchanged between the application and the agent. They include user turns, tool results and status updates. The instruction to plan today's bake is therefore a user-turn event, and the result of a tool the agent uses also travels as an event.